**Root-span attributes repeated on `agent.compaction`**

`agent.compaction`, the Office agents span for a conversation auto-summarization, duplicates seven attributes from the root `agent.query` span: `agent.surface`, `agent.vendor`, `session.id`, `office.platform`, `office.version`, `user.email` and `user.bucket`. The duplication lets compaction events be queried independently in a custom OpenTelemetry collector's data. `user.email` and `user.bucket` are populated only when the user signs in with a Claude account. On Amazon Bedrock, Google Vertex AI and gateway deployments they are omitted from the span entirely.